Customer-owned storage is a requirement of Enterprise Frontier Safeguards (EFS), not an optional add-on. EFS, which is in beta, counts as Zero Data Retention because Sealed Safety Data (prompts, responses and model reasoning encrypted in Anthropic's format) is written to storage that you own. A Claude workspace that stops using customer-owned storage therefore leaves EFS.